**Q: Enterprise Grid. Claude DMs don't work for some users. `@Claude connect` gave me two codes. Which one?**

Redeem the code that starts with `enterprise_`. When a Slack Grid Org Owner or Org Admin sends `@Claude connect`, Claude's reply contains two pairing codes: one beginning `workspace_`, for a single workspace, and one beginning `enterprise_`, for the whole Grid. Claude Tag's one-to-one DMs follow each user's home workspace, so a single-workspace pairing leaves out people homed elsewhere in the Grid. Enter the `enterprise_` code in the pairing step to cover them. Pairing codes are single-use and expire 15 minutes after Claude posts them, so paste it promptly.